**`MessageAccumulator` won't resolve. I imported it from `com.anthropic.models.messages`, same as `Message`. What am I missing?**

It lives in a different package. In the Anthropic Java SDK, `MessageAccumulator`, the class that builds the final Claude message from stream events, is in `com.anthropic.helpers`. The streaming types are spread over three packages:

```java
import com.anthropic.core.http.StreamResponse;
import com.anthropic.helpers.MessageAccumulator;
import com.anthropic.models.messages.Message;
import com.anthropic.models.messages.RawMessageStreamEvent;
```

`Message` (the finished result) and `RawMessageStreamEvent` (one event in the stream) do share `com.anthropic.models.messages`. `StreamResponse`, which `client.messages().createStreaming(params)` returns, comes from `com.anthropic.core.http`. These imports go with the regular `client.messages()` path. If you stream through `client.beta().messages()`, the accumulator class to use is `BetaMessageAccumulator`.